**Q: If we allowlist a marketplace name for Claude Code plugin suggestions, couldn't somebody register a different repo under the same name and get their plugins recommended to our whole org?**

Claude Code checks the source to prevent exactly that. Administrators allowlist a marketplace by listing its name in `pluginSuggestionMarketplaces` in managed settings and, for non-official marketplaces, declaring its source in `extraKnownMarketplaces` or `strictKnownMarketplaces`. On a machine where the allowlisted name is registered from a different source, no suggestions from that marketplace appear. An unrelated source therefore can't borrow an allowlisted name to have its plugins suggested across your organization.

Suggestions also stay off on a machine where the marketplace isn't registered at all. If one developer sees none while colleagues do, check whether the marketplace is registered there and from which source.